Rosalind leads developer experience at a large retailer and wants to know how engineers rate their Claude Code sessions. Her team already gathers Claude Code telemetry in its observability stack, but engineers are not being asked for ratings, so she circulates a spreadsheet each quarter.

Claude Code has a session quality survey, and there is a switch to bring it back. Version 2.1.136, released May 8, 2026, added the `CLAUDE_CODE_ENABLE_FEEDBACK_SURVEY_FOR_OTEL` environment variable, which re-enables the survey for enterprises capturing responses through OpenTelemetry (OTel), the open telemetry standard. That describes Rosalind's setup, because the responses would be collected by the pipeline her team already runs. She has the variable set in the engineers' environment and confirms that their installations are on 2.1.136 or later.